Annual licensing of $600,000 was eliminated at a global enterprise SaaS company, and its database migration finished 58% faster. These two figures belong to a single engagement described in Anthropic's Caylent case study. The migration was carried out with Caylent Accelerate, the agentic delivery system that the cloud consultancy Caylent runs with Claude agents for its customers.